A technical writer hears that Claude drafts the release notes for the Claude Agent SDK for Python and asks how that works without Claude being near the keys that publish the package. The CLAUDE.md file of the anthropics/claude-agent-sdk-python repository describes the arrangement.

Claude writes the changelog in `generate-changelog.yml`. That job has none of the publishing credentials (the PyPI upload rights and the deploy key), and it runs after the upload to PyPI. The `release` job in `build-and-publish.yml`, which holds publishing credentials and does not call Claude, takes only one file from it: `CHANGELOG.md`.

The file is checked on both sides of the handoff. Both jobs refuse `CHANGELOG.md` unless it is a plain text file with no credential-like strings in it. CLAUDE.md tells maintainers to keep the arrangement that way.